A maintenance company has thousands of pages of equipment manuals, and Ingrid, its data engineer, wants Claude to answer technicians' questions from them. Her current workaround is to search the manuals herself and paste likely passages into each request.

Retrieval Augmented Generation, abbreviated RAG, is the topic she should learn. The Claude Academy course "Claude with Google Cloud's Vertex AI" has a module named "Retrieval Augmented Generation" that begins with text chunking strategies and text embeddings. It then presents the full RAG flow and a lesson on implementing that flow.

The remaining lessons cover BM25 lexical search, a multi-index RAG pipeline, reranking results and contextual retrieval. Ingrid can begin with the chunking and embeddings lessons as she decides how to prepare the manuals, then work through the search and reranking lessons. A quiz closes the module.